**Before my tool touches a Claude Enterprise group, can it check whether the API is allowed to modify it?**

Yes. Fetch the group by its `rbac_group_`-prefixed ID with `GET /v1/organizations/rbac_groups/{rbac_group_id}` and read `source_type`. A value of `direct` means your enterprise created the group itself and the Admin API can change it. A value of `scim` means your identity provider provisioned it, so the API can read it, but renames, deletes and membership changes return 400. With the Python SDK:

```python
client = anthropic.Anthropic()

group = client.beta.organization.rbac_groups.retrieve("rbac_group_01UvWxYzAbCdEfGhIjKlMn")
if group.source_type == "scim":
    print(f"{group.name} is managed in the identity provider")
```

The `read:rbac_groups` scope on an Enterprise Admin API key is enough for this lookup.